**Verifying a figure from Claude before passing it on**

Before a number from Claude in Slack gets shared or acted on, it should be verified, since Claude can sound certain and still be wrong. Verification can start in the original ask: a line such as "include the source for every figure" or "show me the query" suits numbers and facts that matter. After the answer arrives, check the source links in it. Follow-up questions like "show me the query you ran" and "which channels did you search?" get Claude Tag to show its work.